The charter of the MCP Server Card Working Group was first recorded on 2026-03-26, the date that its changelog gives for the entry "Initial charter". That charter set out the mission, scope, leadership, decision rights and deliverables of the Model Context Protocol group responsible for defining Server Cards, their document format and their discovery by clients.